All of a veterinary researcher's study notes live in an online drive run by another company. He likes the idea of Claude keeping background about his work in a folder there, but he has never linked the two and does not know where to begin.

A connected third-party cloud drive is one of three places for a folder of files that Claude can reference. The others are a Claude project and a folder on his computer. For the cloud option, he can ask Claude itself for a step-by-step guide on how to make the connection. In the chat where he is setting up his folders, he might write: "I want this folder to be on my cloud drive. Give me a step-by-step guide to connecting it."

Once the folder is in place, both he and Claude write its files, and Claude reads a file when the task needs it.